A laundromat payment app's developer is decoding downloaded batches of log records about Anthropic's access. The draft's fallback case sends any unfamiliar first byte to the newest parser, on the theory that formats stay similar.

Guessing is not allowed here. The batches are entry bundles from the Access Transparency transparency log (beta on Claude Platform), fetched from the Compliance API at `GET /v1/compliance/transparency_log/tile/entries/{index}`. Each leaf entry is a version byte plus canonical JSON. A verifier reading these entries rejects an unknown version byte, and it rejects a leaf whose `type` is neither `anthropic_access` nor `cmek_preserve`.

```python
import json

def parse_entry(entry: bytes) -> dict:
    if entry[0] not in (0x01, 0x02):
        raise ValueError("unknown leaf version")
    leaf = json.loads(entry[1:])
    if leaf["type"] not in ("anthropic_access", "cmek_preserve"):
        raise ValueError("unexpected leaf type")
    return leaf
```

New fields, new event types and rule changes arrive under a new version byte, so an unknown byte may follow rules the parser lacks.